An online bookshop generates product blurbs overnight with Claude, and every failure lands in the log as "generation failed". In the morning nobody can tell whether the key was wrong, the request was malformed, or the job simply sent too much too fast.

The Claude API TypeScript SDK (`@anthropic-ai/sdk`) distinguishes these cases with typed error classes. `Anthropic.BadRequestError` signals a bad request. `Anthropic.AuthenticationError` signals an authentication failure such as an invalid API key. `Anthropic.RateLimitError` means the caller was rate limited and should retry later. `Anthropic.APIError` is the general class, useful for whatever the specific checks did not catch.

With one `instanceof` test per class, the overnight job can log a different line for each cause and put only the rate-limited blurbs back in its queue for a later attempt.